`null` sits wherever a web address should be. That is what a developer for a concert-venue scheduling assistant sees after importing a Claude agent and its vault credentials and running `terraform plan -generate-config-out=generated.tf`. He suspects a bug.

The behavior is expected. The Anthropic Terraform provider treats URLs as sensitive values, so configuration generated during an import leaves them `null`, and he supplies them by editing `generated.tf`. There are three places to look:

* `mcp_servers` on each agent
* `mcp_server_url` on vault credentials
* `token_endpoint` on vault credentials

URLs aren't the only gap in a generated file. Secrets and skill files can't be imported and need adding too. Once everything is filled in, he checks the outcome with `terraform plan` and finishes with `terraform apply`.